A QA engineer wants a sample token from Anthropic to paste into his test suite, so that he can exercise the company's token validation code before anyone in Slack depends on it. He searches the console for a way to generate one.

Claude Tag's federated agent access offers no way to request a test token for your own use. For a gateway, the console's connection check is the only way to have Anthropic send a token to it before Claude does. That check doesn't exist for the token endpoint of an authorization server.

To test end to end, he follows the Verify step in the setup instructions for the connection type: gateway, AWS role, Google Cloud identity, or authorization server. Federated connections need an Anthropic-hosted environment and are available to Claude in Slack channels, so a self-hosted environment can't serve for the test.